**Q: New here. How does Claude find out that my lookup exists and that it takes an ID?**

You describe it in a tool definition and pass that in the `tools` list of your Claude API request. With the Python SDK the definition is a `ToolParam` dict with three keys: `name`, `description` and `input_schema`.

```python
get_record: ToolParam = {
    "name": "get_record",
    "description": "Get a product or supplier record by ID.",
    "input_schema": {
        "type": "object",
        "properties": {"id": {"type": "string"}},
        "required": ["id"],
    },
}
```

The schema says the input is an object with one required string, `id`. Send it with `tools=[get_record]` in `client.messages.create`. When Claude calls the tool, the response has a `tool_use` block, and your code reads `block.input["id"]` and performs the lookup.